When a concert is postponed, a ticketing site's assistant handles requests for money back, and a box-office supervisor must agree to each one. The supervisor may take a while, so the approval request runs through async tools on the Claude Messages API: it gets a `tool_result` with `status: "running"`, and Claude carries on in the meantime.

The guard is an `issue_refund` tool that takes the refund's ID and nothing else. The function behind it looks up the approval of that refund:

```python
def issue_refund(refund_id):
    if approvals.find(refund_id) is None:  # written by the supervisor
        return "failed", "This refund has no approval."
    return pay_back(refund_id)
```

With no approval on record, the application sends a `tool_result` with `status: "failed"`. That block must not also set `is_error`, because a block can't have both fields.